Tomasz maintains the booking site for a chain of climbing gyms. Members currently sign in through a login service that the company wants to leave, and the owners have also asked for a second check at sign-in, beyond the password. They have chosen Auth0 as the new authentication provider, and Tomasz wants to know whether Claude has a plugin that deals with both jobs.

The Auth0 plugin is listed in the Claude plugin marketplace at claude.com/marketplace/plugins/auth0. Its listing describes it as "Essential Auth0 skills including quickstarts, migration from other providers, and Multi-Factor Authentication (MFA)."

Two of those three areas match his list. Migration from other providers corresponds to leaving the old login service, and MFA is the name for the second check that the owners want. The quickstarts are the third area. Tomasz can open the listing, which offers an install option and a link to view the plugin's source.